**Q: I expected a growth report to be all sales numbers. Why does growth-pulse bother with reviews and complaints, and where does it find them?**

Growth-pulse, a skill in Anthropic's Small Business plugin, treats customer sentiment as its leading indicator because, by the skill's reasoning, sentiment moves before revenue does. It draws on four places:

- Recent Google, Yelp and industry-site reviews are gathered via web research.
- PayPal and Stripe supply dispute and chargeback counts and reasons.
- Gmail or Microsoft 365 supplies inbound complaints, cancellation requests and refund asks.
- HubSpot supplies ticket volume and themes, if support runs through the CRM.